Five Claude families, Fable, Mythos, Opus, Sonnet and Haiku, are represented among the 17 models whose conversations can be summarized automatically at a token threshold on two particular platforms. Those platforms share the list exactly, so choosing between them does not change which models are covered. They are Microsoft Foundry (hosted on Anthropic) and Claude Models on Google Cloud (Google managed), and the feature is threshold compaction, a Messages API beta.